**Starting Claude Managed Agents work in a single call**

Up to 50 events, each a `user.message` or `user.define_outcome`, can accompany the request that creates a Claude Managed Agents session, so that it begins in the `running` state. Leave them out and the sandbox is provisioned but the session waits `idle` until you send an event separately. The same create request accepts `agent` (as an id string, a pinned object or an overrides object), `environment_id`, `title`, `vault_ids[]`, `resources[]` and `budget`. The field that carries the opening events is `initial_events[]`.